**Q: My currency-conversion tool should be callable by Claude normally, but also by scripts Claude runs in the code execution sandbox. Do I need two copies of it in the Claude API request?**

One definition covers both. The `allowed_callers` array accepts any combination of its values, so list the two together:

```json
"allowed_callers": ["direct", "code_execution_20260120"]
```

`"direct"` lets the model call the tool in a `tool_use` block. `"code_execution_20260120"` opens it to code running inside a `code_execution_20260120` or later sandbox, which is known as programmatic tool calling.

Check the definition for `strict: true` before you ship this. A user-defined tool that sets `strict: true` can't list a code execution caller, so you have to choose between strict tool use and sandbox access for that tool.